**Q: Copied a snippet from an old Java project with `ThinkingConfigEnabled.builder().budgetTokens(4096)` and pointed it at Fable 5.1. `maxTokens` is far above the budget, yet I get a 400.**

The numbers aren't the cause. Fixed thinking budgets, which set a token amount for Claude's reasoning, are removed on Fable / Mythos 5/5.1/5.2, Claude Opus 4.7+ and Claude Sonnet 5+. Sending `ThinkingConfigEnabled.builder().budgetTokens(N)` to any of them returns a 400 from the Claude API, whatever N is.

These models use adaptive thinking, in which Claude decides when and how much to think. Replace the budget line in your Java SDK request with this:

```java
.thinking(ThinkingConfigAdaptive.builder().build())
```

For cost-quality control, pair it with an effort level through `.outputConfig(OutputConfig.builder().effort(...).build())`.